**403 on a Plugins API call, but my key has `write:plugins`. The code is `sandbox_egress_restricted`. More scopes needed?**

No, this code isn't about scopes. A missing scope is one cause of a 403 in the Claude Enterprise Plugins API, but `sandbox_egress_restricted` points to where the request came from. It was sent from a sandbox in which Claude runs code, and that sandbox has restricted network access.

The fix is to move the call: send the request from outside the sandbox. For example, if Claude prepared the plugin files there, run the upload from your own machine or pipeline. You'll find the code in `error.details.error_code`, which is how you separate this case from other 403 responses.